**Baseline run in "Cost Optimization on the Claude API"**

The baseline run in the Claude Cookbook guide "Cost Optimization on the Claude API" (published August 9, 2026) measured an insurance-claims agent before any tuning. The agent used Opus at `effort=high` with a full tool loop, no prompt caching and no context management. It labeled all 10 eval claims correctly in 36 turns and cost $2.9063 in total, or $0.2906 per task. Later optimizations in the guide had to come in under that figure of about $0.29. Model outputs are nondeterministic, so a repeat of the run can produce different numbers.